**When a channel task needs data only you can reach**

Suppose you give Claude Tag a task in a Slack channel and part of it lies beyond the admin-applied connectors, which are all the shared session uses and which carry service-account credentials. If a connector on your own claude.ai account can reach it, Claude asks you first and proceeds only after you allow it. The resulting actions use your permissions and are logged as yours. This is how Claude Tag uses personal connectors in a channel.